`advisor_result` (plaintext) and `advisor_redacted_result` (encrypted) are the two forms of advice returned by the Claude Messages API advisor tool, a beta feature that lets an executor model consult an advisor model. Either one must go back to the API unchanged in later requests. The server decrypts encrypted advice for the executor. A block from `claude-opus-5-6` is resent exactly as received:

```json
{
  "type": "advisor_tool_result",
  "tool_use_id": "srvtoolu_abc123",
  "content": {
    "type": "advisor_redacted_result",
    "encrypted_content": "EqQBCkYIBRgCIiQ5ZjE0N2M2OC0yYWIxLTRkZTktYjA3ZC1hZTUyMzkxYjhkMmU..."
  }
}
```